During a design review for a meal-kit company's ordering agent on Claude Opus 5.6, a teammate asks what could go wrong if the API handles condensing old turns, and whether a smaller model could write the recaps to save money.

Threshold compaction (beta on the Messages API) summarizes older context automatically at a token threshold, and it currently has two limitations.

First, the summary comes from whichever model the request names. An agent calling `claude-opus-5-6` gets its summaries from Claude Opus 5.6, and there is no option to choose a different or cheaper model for that step.

Second, compaction might fail when the request defines `tools`, as this ordering agent's does. The model occasionally calls a tool instead of summarizing, and the `compaction` block comes back with `content: null`. Setting `instructions` to a prompt that forbids tool calls prevents this, though a message thread doesn't accept `instructions`.